To prepare a background brief on a drug candidate, a medical writer juggles four browser tabs: published papers, preprints, trial registrations, and compound data. He copies results from each into a chat with Claude by hand.

Claude Science, a set of plugins in Claude, can bring connectors for these sources. A connector lets Claude use an outside service. Some of the plugins list these connectors: PubMed, bioRxiv, Clinical Trials (for ClinicalTrials.gov), and ChEMBL. On a Pro, Max, or Ultra plan, Claude connects them when he adds **Claude Science: Life sciences**, if **Create and edit files** and **Use the internet while making files** are on. On Team and Enterprise plans, Claude can connect them for members when an Owner turns on **Claude Science: Life sciences**.